**I assumed a Claude request was either a cache hit or a miss. Why does my response show tokens both read and written?**

Prompt caching isn't all or nothing. A single request can set several cache breakpoints (markers for content to store), so one that contains both cached and new content may show cache reads and cache writes together, as `cache_read_input_tokens` and `cache_creation_input_tokens` in the usage field.

A typical case is keeping the same tool schemas while changing the system prompt. Claude reads the tools from the cache and writes the new system prompt to it. One condition applies: you get that partial read only when the tools alone reach the minimum cacheable length. A breakpoint whose content up to that point is under the minimum doesn't write anything, which leaves no tools entry to read.